Ten circumstances can end a participant's receipt of a study intervention. Three are decisions: the investigator identifies a safety concern, the participant withdraws consent for the intervention but agrees to follow-up, or the sponsor terminates the study or deems the intervention unsafe. The other seven are disease progression per protocol-defined criteria, unacceptable toxicity, an intercurrent illness preventing safe continuation, a major protocol deviation, pregnancy, persistent non-compliance and death. This set of discontinuation criteria comes from the clinical-trial-protocol skill in Anthropic's GitHub repository anthropics/healthcare.